**Stress-testing the rulebook in the Claude Code Migration Kit**

The Claude Code Migration Kit (GitHub repository anthropics/code-migration-kit-with-claude-code) is a set of prompts, templates and scripts for large-scale language migrations. Its rulebook settles each translation question once, so that agents do not answer it differently. At the end of Step 1 that rulebook has never met real code, so Step 2 tests it before any fan-out, the stage at which parallel agents translate the codebase. The prompt is `prompts/03-stress-test.md`, and it has two parts.

The first part is the bakeoff. Two translators work in separate contexts: one follows the rules, and the other never learns that they exist. A diff inspector compares their output and converts each difference into a verdict on a rule.

The second part is the pilot, which runs the production pipeline exactly as the fan-out will run it. Its grade measures obedience to the rules, not the quality of the output.

Any amendment that Step 2 produces is queued for the human. Agents never apply amendments themselves.

One piece of setup must come earlier. The kit bans expensive operations by configuration rather than by request, through entries called denies. The human copies `templates/settings.json` to the target repo's `.claude/settings.json` before prompt 03, since the pilot needs the denies live. They remain active through Step 4 (prompt 05), and the test denies come back for Step 6's fix loops. `templates/settings.README.md` describes the file.

The bakeoff is invalid for a redesign migration, where a diff between rule-following and native translations measures the redesign, not the rules. There the kit substitutes adversarial review of the design doc and disposable full runs, in which the whole migration is run cheaply, reviewed, used to fix the rules and discarded.